How many containers need rebuilding when a company issues its own certificates? A developer at a textile mill asks this while connecting the loom-scheduling server to Claude through a gateway that decrypts outbound traffic. He has blocked out time to rebuild everything.

The answer is one or none. His MCP tunnel in Claude Enterprise uses the mill's own certificates and no setup token, so the count depends on what the TLS-intercepting forward proxy inspects:

- **Inspect all connections:** add the forward proxy's certificate authority (CA) to `tunnel-client` alone.
- **Exempt the tunnel client:** build no images, and go straight to configuring the forward proxy.

`tunnel-gateway` stays as Anthropic published it in both cases. This shortcut doesn't hold for a running install whose CA was created by the setup component. That install still needs the forward proxy's CA in `tunnel-gateway`, even after its setup token is revoked.